A QA analyst at a company on the Enterprise plan wants Claude to click through a native test tool. He updated Claude Desktop and restarted it, yet the app still reports an old version number. What he needs is computer use, the Code tab feature that lets Claude control the screen. It is in public beta for Team and Enterprise plans, where it requires Claude Desktop v18.33141.0 or later.

If his version is still below v18.33141.0 after updating, he should check for updates again later. When a device policy has turned off auto-updates on his machine, the route is different: he asks his administrator for v18.33141.0 or later. Separately from the version, an Owner must turn on computer use in **Organization settings > Capabilities**, and some organizations can't turn it on.